**I want a little "source" link next to Claude's answers in my app. Which field in a Claude API document citation has the URL?**

None of them does. A citation for a document has no web address, so your app decides what the link opens. A good option is to open the document itself at the quoted sentence, for example showing your returns policy at the line Claude relied on.

The citation's start and end numbers tell your app where that sentence is. For plain text, use `start_char_index` and `end_char_index`, which count characters from 0. For a PDF, use `start_page_number` and `end_page_number`, which count pages from 1. In both cases the end number is one past the end of the quote.